**Code execution pricing covers programmatic tool calling**

Code execution pricing is also the pricing for programmatic tool calling on the Claude API, the feature that lets Claude's code invoke tools from the container (tool version `code_execution_20260120` or later). Token counting follows a specific rule. Results returned to programmatic calls are not part of input/output token usage. What does count is the final code execution result, along with Claude's response.